The grant-rfp-writer skill in Anthropic's Small Business plugin tells Claude to report how many solicitations survive each filter stage and why others were cut, since an owner only trusts a filter whose discards are visible. Its example reads:

```
DIBBS, Jul 24: 312 solicitations
  → 47 in your NAICS
  → 19 small-business set-aside
  → 11 within your size range
  → 4 with feasible deadlines
  → 2 recommended for full go/no-go review

Cut for deadline: 5 (all due within 3 days)
Cut for size: 8 (over USD 2M, above your bonding)
```

Near-misses are shown weekly, not daily. Repeated patterns in cuts are strategic information worth raising as a business decision.